To keep requests small, a tabletop role-playing game master app sends Claude only the last 30 messages. It also has a map generator that runs for minutes, handled with async tools on the Messages API: a `tool_result` with `status: "running"` now, and late results under the same `tool_use_id` afterward. In a talkative session, the window slides past the original map call.

The trimming code needs two guards, because the API reads a call's state only from the conversation. While the map call is running, the call and all of its results stay in `messages`. After the call has ended, the call and its first result stay for as long as `messages` contains any later result of that call. If the finished map's result is still inside the window, the older `tool_use` block and its first running result are kept with it.